A contractor named Tomás is writing a small wrapper function that fetches a logistics company's vaults from the Claude API. Before he fixes the function signature, he wants to know which options a caller could pass through, so that he exposes neither too few nor invented ones.

The beta List Vaults endpoint, `GET /v1/vaults`, takes three query parameters, and all three are optional:

- `include_archived`, a boolean that decides whether archived vaults appear in the results.
- `limit`, a number that caps how many vaults come back per page.
- `page`, a string that selects a later page, using the `next_page` value from a previous response.

His wrapper therefore needs three optional arguments. A request with none of them, plain `GET /v1/vaults`, is valid and returns the first page with the default settings.